Enterprise Frontier Safeguards (EFS), Anthropic's misuse detection offering compatible with zero data retention, uses storage in the customer's own account. That storage is either Amazon S3 or Google Cloud Storage, depending on where the customer uses Claude. The cloud provider bills for it as usual, and the bill covers reads, writes and key operations, plus any applicable network transfer.